**Which response fields hold Chat and Cowork unified data in the Claude Enterprise Analytics API?**

It depends on the endpoint. Chat and Cowork unified is the experience that brings Cowork's features into claude.ai chat. For user activity, and for skill, connector, and plugin usage, read the `chat_cowork_unified_metrics` object. Activity summaries, which give organization-level active user figures, use three count fields instead:

- `chat_cowork_unified_daily_active_user_count`
- `chat_cowork_unified_weekly_active_user_count`
- `chat_cowork_unified_monthly_active_user_count`

A dashboard that reads only the chat and Cowork fields misses most activity from people on Chat and Cowork unified, so map the object and the three counts as a separate product.